When `AWS_BEARER_TOKEN_BEDROCK` is present in the environment, an Anthropic Terraform provider block with `platform = "bedrock"` goes no further. The reason is that Claude Managed Agents on Amazon Bedrock doesn't accept an Amazon Bedrock API key. Remove the variable, and the provider signs requests with AWS credentials from the default AWS credential provider chain or from the profile in `aws_profile`.

```bash
unset AWS_BEARER_TOKEN_BEDROCK
terraform apply
```